**OpenSTAAD MCP Server: prerequisite**

The OpenSTAAD MCP Server, Bentley Systems' plugin that lets Claude interact with STAAD.Pro models, depends on STAAD.Pro itself. The software must be installed locally, and it must also be running. Users who don't already have STAAD.Pro can download it from Bentley at www.bentley.com/software/staad to get started with the server.